**Signs that an instruction is in the wrong place**

Ben, a technical writer who maintains a docs site, has edited one line of his `CLAUDE.md` instruction file three times. It began plain, went bold and now starts with "IMPORTANT," yet Claude Code still sometimes skips regenerating the site index. He also has a hook, an instruction that Claude Code applies itself, that forces his favorite bullet style, even on pages where it looks odd.

Both are misplaced. If a user keeps adding emphasis to a `CLAUDE.md` line and Claude still misses it, the line belongs in a hook, because no wording guarantees that Claude follows it. The reverse also holds: hooks for things that are only preferences should be deleted so Claude can decide.

Ben should move the index step into a hook and delete the bullet-style hook.